# How to cancel Claude Pro, Max, or Ultra on the web or Claude Desktop

These steps apply if you bought your paid plan on the web version of Claude (claude.ai) or in Claude Desktop for Mac, Windows, or Linux.

## Check the date first

Cancel at least 24 hours before your next billing date. That margin is what keeps you from being charged for the next billing period.

## Steps

1. Log into your account in a web browser, or open the Claude Desktop app.
2. Find your initials or name in the lower left corner and click there.
3. Select "Settings" from the menu that appears.
4. Navigate to Settings > Billing. The direct address is claude.ai/settings/billing.
5. Click the "Cancel" button.

## What happens afterward

Your access doesn't stop when you click the button. The cancellation takes effect when the current billing period ends, and you can keep using Pro, Max, or Ultra until that point.

Usage credits that you purchased are not refunded when you cancel. The balance remains on your account, but usage credits work only with an active paid plan. Once the billing period is over and the plan has ended, you can't spend that balance unless you have an active paid plan again. If you want to use those credits, the rest of your current billing period is a time when you still can.